A junior developer at a language school is building the web address for a request that removes a Zoom meeting's recordings. He notices that some meeting identifiers contain a slash, the same character that separates the parts of a URL path, and wonders how to insert them safely.

The Recording Download Pipeline guide, part of the partner-built Zoom plugin in the anthropics/knowledge-work-plugins repository, says to double-encode a Zoom meeting UUID if it contains `/` or `//`. Double-encoding means passing the UUID through `encodeURIComponent` and then passing the result through it a second time, before placing it in the recordings API URL. The guide's `deleteZoomRecording` function does this on its first line, with no conditional check, and uses the result in its DELETE request:

```javascript
// Double-encode UUID if it contains / or //
const encodedUuid = encodeURIComponent(encodeURIComponent(meetingUuid));

await axios.delete(
  `https://api.zoom.us/v2/meetings/${encodedUuid}/recordings`,
  {
    params: { action: 'trash' },
    headers: { 'Authorization': `Bearer ${accessToken}` }
  }
);
```